A golf course's developer has a long briefing for a Claude tee-time assistant and wants it at the start of each conversation, without overwriting a chat that is already under way in the Python Streamlit app.

The Streamlit app in Anthropic's customer support agent guide seeds the history this way:

```python
import streamlit as st
from chatbot import ChatBot
from config import TASK_SPECIFIC_INSTRUCTIONS

if "messages" not in st.session_state:
    st.session_state.messages = [
        {"role": "user", "content": TASK_SPECIFIC_INSTRUCTIONS},
        {"role": "assistant", "content": "Understood"},
    ]

chatbot = ChatBot(st.session_state)
```

The briefing, `TASK_SPECIFIC_INSTRUCTIONS` from `config`, reaches Claude as the first `user` message, and an `assistant` message `"Understood"` follows it. The `if` check stores the pair only when no `messages` entry exists yet. `ChatBot`, the class that calls the Claude API, receives the session state, appends to the same list and sends it with each request.